**Why a rewritten transcript fails on one Claude model and is never examined on another**

Sending an edited conversation back with its old `thinking` blocks has different consequences depending on the model in the request. Models that lack preserved thinking make no comparison at all. Claude Mythos 5.1 enforces the comparison by default. For Claude Fable 5.2, Claude Mythos 5.2 and the 5.6 models, all accounts are subject to enforcement and nothing like a record-only mode exists. The comparison, which ties each block to the system prompt, tools and messages that preceded it, is the preserved-thinking check.